Before splitting a billing module in two, Yusuf wants the approach worked out first. He has been opening his Claude Code prompts with "think about the design, don't start editing yet."

Plan mode and the built-in Plan subagent address this need. Plan is a planning agent that Claude can use during plan mode to design an implementation, and designing implementation plans is its purpose. Its tools exclude Edit, Write, and NotebookEdit, though they include Bash and MCP tools.

Plan inherits its model from the parent conversation. The exception is when you set `CLAUDE_CODE_SUBAGENT_MODEL` and also force that model onto every subagent. Yusuf should also know that Plan starts without his CLAUDE.md files and without the git status snapshot, which keeps its research fast and inexpensive.